Kavita is furnishing her first flat in Jaipur and changes her mind often. She wants to know whether a shopping add-on for her assistant can both find items and let her rework her basket as she goes, swapping things in and out or starting over.

Shop by Razorpay, listed on the Claude marketplace, has named tools for both jobs. Two handle product discovery:

```
search_products
get_product_details
```

Five handle the cart:

```
add_to_cart
update_cart_item
remove_from_cart
view_cart
clear_cart
```

The discovery pair covers searching for products and getting details on one. The cart tools cover adding an item, updating an item already there, removing one, viewing the cart, and clearing it. For someone like Kavita, who might add a lamp, drop it and later empty the whole cart, Shop by Razorpay has a tool for each step. She adds it through its "Add to Claude" link.